The network prerequisites for a Claude Enterprise MCP tunnel behind a forward proxy hold for any install, new or existing. You need the address of a forward proxy that allows the tunnel stack's connections to Anthropic. You need a path for other outbound connections, such as image pulls. If your organization has an IP allowlist, it also needs an entry for the forward proxy's egress address.